**Planning a move from the Claude API to Claude Platform on AWS. Do any models lose fallback credit?**

*We retry refusals ourselves and currently use Claude Opus 5.6, Claude Sonnet 5.5, and Claude Mythos 5.2.*

One of your three does. Fallback credit, the discount for retrying a refused Messages API request on another model, is in beta on Claude Platform on AWS for eight models: Claude Fable 5.2, Claude Fable 5.1, Claude Fable 5, Claude Opus 5.6, Claude Opus 5.5, Claude Opus 5, Claude Sonnet 5.6, and Claude Sonnet 5.5. Claude Opus 5.6 and Claude Sonnet 5.5 are covered. Claude Mythos 5.2 isn't listed there, and neither is Claude Mythos 5.1, although the Claude API supports both. The `fallback-credit-2026-07-01` header works on both platforms.